**Isn't `tool_use_id` enough to match a result to its call? My generic tool loop only sends that, and browser results get rejected.**

For the browser use tool (`browser_toolset_20260801` on the Claude API) you also need `toolset_name`. Every `tool_result` that answers a member call, such as `left_click` or `read_page`, must echo `"toolset_name": "browser"` exactly. Omitting the field or sending a different value causes an `invalid_request_error`.

```json
{
  "type": "tool_result",
  "tool_use_id": "toolu_01EgTXj1FjE2FCTt2zNFWLao",
  "toolset_name": "browser",
  "content": [{ "type": "text", "text": "Clicked element ref_5." }]
}
```

The rule also runs the other way: `toolset_name` on a result whose call wasn't a member call is rejected too. Make your loop add the field to browser member results, including error results, and to no others.